**Changing the page size when listing an RBAC Role's permissions**

By default, a request for a role's permissions in the Claude API uses a page size of 20 items. A Claude Enterprise organization (the only kind with access to the RBAC Roles API, where RBAC means role-based access control) can ask for as few as 1 or as many as 1000 items per page. On the List RBAC Role Permissions endpoint, the query parameter that controls this number is `limit`. The request below asks for the largest page allowed.

```bash
curl "https://api.anthropic.com/v1/organizations/rbac_roles/$RBAC_ROLE_ID/permissions?limit=1000" \
    -H 'anthropic-version: 2026-10-21' \
    -H "Authorization: Bearer $ANTHROPIC_API_KEY"
```